A graphic designer tidying her browser finds entries from claude.ai whose names mention a color scheme and a sidebar. She wants to know whether they are optional extras that she can switch off.

They are Anthropic's preference cookies. All four are first-party, meaning they come from Anthropic itself, and each lasts 1 year. They differ in the domains they apply to:

- `CH-prefers-color-scheme`: anthropic.com, claude.ai and console.anthropic.com
- `lastActiveOrg`: anthropic.com and claude.ai
- `console-sidebar-expanded`: anthropic.com and claude.ai
- `user-sidebar-visible-on-load`: claude.ai only

Anthropic counts site preferences as basic functionality of its Services, so these four are necessary cookies and cannot be refused. They belong to neither the analytics nor the marketing category, the two kinds that are not necessary to deliver the Services.